Granting or withholding MCP tools for a Claude Code subagent can be done per server in its frontmatter. To block all MCP tools regardless of server, put `mcp__*` in `disallowedTools`. To block only the `github` server while leaving other tools intact, put `mcp__github` or `mcp__github__*` there. To hand over all of that server's tools, use the `tools` field with the trailing `__*` form:

```yaml
tools: mcp__github__*
```